**Biggest use category for Claude Cowork?**

"Business process and operations," at 33.4% of the Claude Cowork sessions that Anthropic sampled from May 11–31, 2026. The category covers tasks such as pulling scattered updates into a single report, building onboarding checklists and reconciling spreadsheets. Anthropic explained its size by pointing out that these tasks span many roles: people in finance, HR and administrative jobs are all likely to use Cowork for them. It added that its 20-category taxonomy had no standalone categories for marketing, finance or HR, which is likely part of why this one took up a third of the sample.